**Auto-merge rule for dependency bumps: fine for the Anthropic provider if the major number stays put?**

*Our bot merges any update that changes only the minor version, on the theory that breaking changes come only with a new major version.*

That theory doesn't fully hold for the Anthropic Terraform provider. It generally follows the conventions of Semantic Versioning 2.0.0, but some backward-incompatible changes can ship in a minor version. The provider is also in beta, so resource types and their arguments can change in ways that require configuration updates. An unchanged major number therefore doesn't guarantee that your configuration still works after the bump. Take this provider out of the auto-merge rule, review minor upgrades by hand, and commit your lock file so that you pick when a new release comes in.